How closely a generated draft matches a writer's own voice can be given a score instead of being left to guesswork. One Claude marketplace plugin does this for each draft and rewrite, using a voice-fidelity metric called LUAR that its listing calls validated. That plugin is Idiolect.